**Q: I declared our network-drive marketplace under `extraKnownMarketplaces` in the repo's `.claude/settings.json`. That should make Claude Code trust it, yet it's still "added but ignored." Why?**

The setting is right, but it's in a file that doesn't count for this purpose. Claude Code ignores a plugin marketplace (a catalog it installs plugins from) on a network location unless that marketplace is declared under `extraKnownMarketplaces` in your user settings or in managed settings. A declaration in a repository's `.claude/settings.json` doesn't qualify, and neither does one in `.claude/settings.local.json`.

Move the declaration to user or managed settings to keep the marketplace on the network location. The alternative is to run `claude plugin marketplace remove <name>`, re-add the marketplace from a copy on your computer, and reinstall its plugins, which the remove command uninstalls.